Sign in with Claude setup opens with three steps in the Claude Console. First, the developer creates an OAuth app. Next, under What the app can do, the developer selects "Sign in with Claude for individuals." Third, the developer accepts the terms when the prompt appears. The feature is in beta, setup needs the Admin role in a Console organization, and organizations managed through a cloud provider can't create an app.